A hackathon team has one evening to build a bot that turns city council meeting notes into short summaries, using Claude through the sponsor's Azure account. The organizer wants a checklist so nobody loses an hour to missing permissions.

Claude in Microsoft Foundry has three requirements and one optional tool:

1. An active Azure subscription.
2. Access to the Foundry portal at https://ai.azure.com/.
3. An Azure role-based access control (RBAC) role for the Foundry resource, such as **Foundry User** or **Cognitive Services User**. The resource is the object that holds security and billing configuration.
4. Optionally, the Azure CLI.

The Azure CLI is useful for teammates who want Microsoft Entra ID tokens from the command line:

```bash
az account get-access-token
```

Because the role is held on the Foundry resource, the organizer arranges it once that resource has been created or selected in the portal.